Context from one client's matter must not leak into another's, and Anthropic's AI Governance plugin (ai-governance-legal, claude-for-legal repository) addresses that with a default rule. As its matter-workspace skill states the rule, a skill at work in matter A does not ever read the files under `matters/B/`, whichever other matter B may be. The matter-workspace skill presents this as a confidentiality guarantee and as the reason the setting exists. The rule holds while the `Cross-matter context:` flag in the practice-level CLAUDE.md is `off`, which is how it is set by default.